**Some `tool_use` blocks need the finished output**

Before an async tool loop replies "still running" to a call, it should check who made the call. With programmatic tool calling in the Claude Messages API, calls made by Claude's code are never async and take a final result. A late result for some other call may travel in that same message. You can recognize these calls because code execution is named in the `tool_use` block's `caller` field.